`NOT ACTIVE`, printed together with exit code 3 by a tool from the accelerated release, means that the tool kit's mode cannot start on that machine, according to the Binder Gauntlet guide (anthropics/life-sciences). A kit never falls back silently to the unmodified tool. The reason appears on the `NOT ACTIVE` line itself. Most kits offer a dry run that shows what would start on the machine:

```bash
bash run.sh check
```

Users then either fix what the line names or choose another mode, in which case the control proteins must be run in that mode as well.